**Q: When Claude turns down a request on policy grounds, can the API retry it on a different model by itself, or do I have to write that retry loop?**

The Claude API's beta Messages API can do this on the server through the `fallbacks` parameter of a `/v1/messages` request, typed `BetaFallbacksParam`. It is an opt-in retry: when the model you requested declines for policy reasons, the server tries the request again on one or more substitute models. The parameter takes one of two values. You can pass an array of `BetaFallbackParam` entries, each naming a substitute `model`, or you can pass the string `"default"`, which asks for the requested model's server-defined default fallback configuration.

```json
"fallbacks": [{"model": "<substitute-model>"}]
```

```json
"fallbacks": "default"
```